Storage in the Message Batches API includes the Messages requests that a developer submits to Claude as well as the responses generated for them. Both kinds of data are kept for at most 29 days. The starting point of that period is the batch's creation, recorded as `created_at`, and not the end of processing, recorded as `ended_at`. Once the 29 days have passed, the results of the batch are no longer available for download.